**Inline or external: where a Claude Code plugin's hook configuration goes**

Fifty lines is the guideline in the plugin-dev manifest reference for placing hook configuration: a simple plugin, with under 50 lines, can write it inline in the manifest. A complex plugin should move it into an external JSON file, and multiple hook sets belong in separate files, split by context. Both styles are expressed through the `hooks` field of the Claude Code plugin's `plugin.json`, which accepts an inline object or a string path and defaults to `"./hooks/hooks.json"`.